**A teammate told me every hook in a Claude Code mod must call `next` or it's a bug. One of ours just returns an object. Is it broken?**

Not necessarily, because skipping `next` is how a hook answers an event itself. A hook is a mod's event handler, and `next` is the next handler in the event's middleware chain. When the hook returns a result without calling `next`, it short-circuits that chain, so later mods and Claude Code's own behavior don't run.

Check that the returned object fits the event. Each event has its own result shape, listed in the mod type declarations. A `tool.call` hook, for instance, can return an object with a `deny` text to refuse the call. If your hook was only meant to watch the event `e`, it should return `next(e)` instead.